**`kubectl logs` commands for self-hosted Claude Managed Agents**

Two `kubectl logs` commands cover self-hosted Claude Managed Agents on Kubernetes. Run them in a terminal where `$server` is set to the name of the server's Deployment:

```bash
kubectl -n cma-server logs job/$server-migrate
kubectl -n cma-server logs -l anthropic.com/role=server --prefix --tail=20
```

The first prints the migration log, which covers the database schema change before startup. The second prints the end of each server's log. Changing `--tail=20` to `--tail=-1` returns the whole server log for searching.